A data engineering manager worries that tight central control over AI will make the tools so slow to reach that staff ignore them. Wilson Tsai, Head of Data & AI Engineering at the fund administrator Alter Domus, spoke to that tension in Anthropic's case study of the company. He said: "We didn't want ten teams building ten different ways to ask an AI a question. Claude gave us one platform we could govern properly and still get out of people's way fast enough that they'd actually use it." In practice, Alter Domus runs every AI call through one governed platform with one set of guardrails, built on Claude and Amazon Bedrock. The study reported that its assistant DomusAI reached 95% of employees.